A marketing manager at a travel agency hears from IT that HubSpot is "all hooked up" for Claude. Before she announces it to her team, she wants a quick way to confirm that it works, without inventing a test question about a real deal.

The HubSpot connector for Claude Tag has a simple check. She goes to a channel where the connector is on, starts a new thread, and sends:

```text
@Claude what can you access from this channel?
```

Once the connector is live, HubSpot appears in the list that Claude returns. Two conditions matter for the test: the channel must be one where the connector is on, and the thread should be new. New threads pick up the connector on their own, whereas in an existing thread she would have to ask Claude to use HubSpot by name.